**Q: When did Claude become usable for US government compliance workloads on Google Cloud, and what exactly was authorized?**

Anthropic announced on April 2, 2025 that Claude models were authorized for two kinds of workloads through Google Cloud's Vertex AI platform: FedRAMP High and DoD Impact Level 2 (IL2). FedRAMP is the Federal Risk and Authorization Management Program, and IL2 is a Department of Defense impact level. According to Anthropic, these authorizations let federal civilian agencies and defense organizations use Claude while meeting their strict regulatory compliance requirements. The company described the result as helping those customers balance innovation and security. Both authorizations in that announcement applied to Claude as accessed through Vertex AI.